On an `oauth2_jwt_bearer` credential, `scope` travels in exactly one place: the `scope` claim of the JSON Web Token (JWT) that Claude Tag signs. The field is optional in the Claude Tag API, which is in beta for Claude Enterprise organizations only. Because nothing else in the exchange carries the value, a service that doesn't look for it in the JWT can issue an access token with either more access or less access than the credential requested.